**Q: Claude for Manufacturing: where can the actual rate numbers show up?**

In four places. The plugin's audience rule, which decides who may see commercial values such as the labor rate, burden rate and margin rules, allows them in:

1. the internal cost-basis sheet
2. the internal margin line
3. priced downtime in the morning report
4. the approval draft in step 10 of the `onboarding` skill

The last one has a condition attached. The values appear in that draft once, so the plant can check them before they are written. The first three are internal working artifacts, where a rate on file is multiplied out and shown.